Elena is an AWS engineer wiring Claude in Excel to Bedrock for a customer whose Microsoft tenant signs in through the `.us` login host. She is about to reuse the trust setup from a commercial customer and wonders whether anything must change.

One value must. When the Claude Office add-in uses Bedrock, it presents the user's Entra ID token as the STS web identity, a form of workload identity federation (WIF). A `.us`-issued idToken has this issuer:

```
https://login.microsoftonline.us/{tenant}/v2.0
```

The AWS OIDC identity provider must be configured with that issuer, not the `.com` one. Elena's copied setup points at the `.com` issuer, so she configures the provider with the `.us` address instead, substituting the customer's tenant for `{tenant}`. This rule comes with the manifest guidance in Anthropic's claude-for-msft-365-install plugin.